**Simulating many short-lived sessions**

An MCP server behind a gateway mostly faces sessions that come and go quickly. Long-held sessions from the MCP Inspector's `--load-connections` never stress that pattern, since they are opened once and kept. To stress it, have every worker open a session, send a set number of calls, close it and begin again. The server must use HTTP or SSE, `--load-connections` must be left off, and the CLI's first connection handles sign-in because the cycling sessions use only stored credentials. Enable this with `--load-churn`, and set calls per session with `--load-churn-calls`, which defaults to `1`.